**Design note: one EFS storage tool, implemented in Java and in Rust**

*Context.* Two teams maintain tooling that calls the Admin API to set up customer-owned storage on Google Cloud Storage, one with the Anthropic Java SDK and one with the Rust SDK. Customer-owned storage, a feature of Enterprise Frontier Safeguards (EFS, in beta), keeps a workspace's Sealed Safety Data in a bucket in the customer's cloud account. This note records what the two implementations share and where they part.

*Decision 1: the Rust build enables a feature.* The Rust SDK's Admin API methods are available only after they are turned on, so the Rust project adds the dependency this way:

```bash
cargo add anthropic --features admin
```

*Decision 2: workspace calls pass the beta name explicitly.* Both SDKs attach `anthropic-beta: efs-2026-10-01` to requests about an External Storage, which is Anthropic's record of the bucket. Neither does so for a workspace request that sets `inference_data_privacy`. The attach and detach code in each implementation therefore hands `efs-2026-10-01` to the SDK.

*Decision 3: error handling is written per language.* In Java, a refused request makes the SDK call fail, and the error's text includes the complete response body, where `error.details.error_code` can be read. The Python, TypeScript, C#, Go, PHP and Ruby SDKs behave the same way, so a later port to one of them can reuse the approach. Rust is the exception: its error text does not hold the body, and the code calls `error_code()` on the API error instead.